**Q: GPL v3.0: when I pass a copy on, who licenses the recipient, and must I police them?**

The original licensors license the recipient, and you have no policing duty. Section 10 of the GNU General Public License v3.0, titled "Automatic Licensing of Downstream Recipients", says that each time you convey a covered work (a work under the License), the recipient automatically receives a license from the original licensors to run, modify and propagate that work, subject to the License. It adds that you "are not responsible for enforcing compliance by third parties with this License." This text appears in the THIRD_PARTY_NOTICES.md file of the anthropics/skills repository, which reproduces the GPL v3.0 for FFmpeg 7.0.2.